A marketing-copy platform scripted its launch test: send a few Claude requests, then watch the company's bucket for new files. Now a second workspace is about to write to a bucket that another workspace already feeds, and a newly signed agency holds its own bucket. The developer asks whether the script still fits.

The usual verification for Enterprise Frontier Safeguards (EFS) looks for new objects under `slab/` or `safeguards-data/slab/` in the platform's bucket. Two cases use another check, and this platform has both.

When another workspace already sends data to the bucket, the platform follows "Check your setup" in the EFS setup guide. When the customer holds their own bucket, as the agency does, the platform uses the check for a linked workspace, the workspace that carries that customer's requests.